**Q: Checking my notes on Claude for Small Business: Clay finds prospects but I still choose who gets contacted, yes? And where do HubSpot and Zapier fit?**

Yes. According to the partner statement about Clay in Anthropic's announcement of new Claude for Small Business workflows and integrations, Clay finds the prospects, scores them against your best customers, and tells you what to lead with. It adds, "The owner decides who hears from them."

The HubSpot statement in the same announcement says every new lead gets answered, followed up, and logged to the CRM. Zapier's role, per its statement, is letting owners connect apps they already use, including ones without a native connector.